**We attached our own encryption key on Claude Platform. If Anthropic preserves something for an investigation, does that content stay under our key?**

It does not. For an organization using a customer-managed encryption key (CMEK), content that Anthropic preserves beyond the standard retention window gets re-encrypted outside that key. This lets the investigation carry on without depending on your key. The move is limited to the preserved content, and everything else that Anthropic retains for you stays under your key.

Access Transparency, the audit record of Anthropic's access to your data, shows the movement: a `cmek_preserve` event in your Compliance API Activity Feed serves as your record that the content left your key.